**Q: My habit is to force a dummy tool call and treat its arguments as JSON output. What should I do on Claude Opus 5.6?**

Use structured outputs, the Claude API feature for responses that follow a JSON schema. Claude Opus 5.6 returns a 400 error for forced tool calls, so the dummy tool trick isn't available there. Send the schema in `output_config.format`:

```json
{
  "output_config": {
    "format": {
      "type": "json_schema",
      "schema": {
        "type": "object",
        "properties": { "city": { "type": "string" } },
        "required": ["city"],
        "additionalProperties": false
      }
    }
  }
}
```

Your parsing code changes too. Check `stop_reason` first, and when it is `end_turn`, read the JSON from the response's last `text` block. Any other stop reason can leave the JSON missing or incomplete.